More than sixty million cross-linked life science records, written as 60M+ in the Claude marketplace listing, are what one connector says Claude can search and reason across. The collection takes in peer-reviewed publications and conferences, along with clinical trials, drugs, genes, regulatory approvals and patents. That figure and that scope come from the listing for the Amass Connector.